Loading every instruction and reference file up front would spend context on material a task may never touch. Claude Platform's Agent Skills, which are packaged directories of expertise that Claude draws on when relevant, avoid that by releasing content in steps: a short metadata entry is always present from startup, the main instructions follow when a request triggers the Skill, and resources and code come last, as needed. These steps are called Level 1, Level 2 and Level 3+, and the approach as a whole is named progressive disclosure.